After deleting the Secrets of a compromised MCP tunnel in Claude Enterprise, an engineer at a streaming music service lists the namespace and still sees `mcp-tunnel-setup` pods. They come from a setup Job that failed earlier in this Helm install.

When a failed setup Job or its pods remain, remove the Job along with its objects:

```bash
kubectl delete job,sa,role,rolebinding,netpol -n mcp-tunnel \
  --field-selector metadata.name=mcp-tunnel-setup
```

The field selector limits the delete to objects named `mcp-tunnel-setup`. On Argo CD, an object may stay even after this command. In that case, remove its `argocd.argoproj.io/hook-finalizer` finalizer, for example with `kubectl edit`. An install that has another name uses that name wherever `mcp-tunnel` appears.